**Q: I've shipped with the Zoom Probe SDK before and I'm about to bump the version. I suspect option names aren't guaranteed to stay put. Am I being paranoid?**

You're not. The Probe SDK preflight runbook in the partner-built Zoom plugin (Anthropic's knowledge-work-plugins repository) warns that API and option naming can drift by version, and says to validate names against the current Probe SDK reference.

For upgrades it names two things to re-check: renderer option naming and report field names. It also says to re-check browser compatibility assumptions against current docs. The official docs it points to are https://developers.zoom.us/docs/probe-sdk/ and https://marketplacefront.zoom.us/sdk/probe/index.html. Its decision tree ties a report schema mismatch to version drift between the docs and the installed package.